Lena, a game developer who uses VoiceOver, wants Claude to plan a refactor first and edit files later. She knows a key combination switches between those ways of working, but she has been counting keypresses and hoping she landed on the right one.

The combination is `Shift+Tab`, which cycles Claude Code's permission modes. In screen reader mode, started with `claude --ax-screen-reader`, Claude Code announces the permission mode she lands on, such as `[plan mode on]` or `[accept edits on]`. She presses `Shift+Tab` until she hears the one she wants. Claude Code prints the announcement once and doesn't repeat it on later redraws, so it won't keep interrupting her.

The announcement has a limit. Claude Code doesn't announce a permission mode change made with a command, such as entering plan mode with `/plan`. If Lena wants spoken confirmation, she uses `Shift+Tab`.